The architecture of Anthropic's cookbook "Content policy enforcement with Claude" uses Claude in exactly two places, the compiler and the extractor, and neither one decides the verdict. The work divides into authoring and runtime. During authoring, the compiler turns policy prose into a validated, versioned ruleset. At runtime, the extractor pulls typed fields from each submission, and a pure-function rule engine produces the verdict from those fields.